**Decision Guide: Which Question to Ask an Investigation Log**

"Query the log" is Mode 3 of the internal-investigation skill in the employment-legal plugin of Anthropic's claude-for-legal GitHub repository. It starts with `/employment-legal:investigation-query` or with any question phrased against the investigation, and the skill tells Claude to read the full log before answering. Five query types are covered.

**To learn what someone said, ask a factual query** ("what did X say about Y"). The answer comes from log entries and cites entry IDs. When the log is silent, the prescribed reply is: "I have not seen any information on [topic] in this investigation log ([N] entries reviewed). This may be worth flagging as a gap."

**To see disagreement, ask a conflict query** ("where do accounts conflict"). Every `contradicts_entry` link, the log field that points to a conflicting entry, is surfaced. Each comes with a statement of the conflict, the entries in tension, and any documentary evidence bearing on it.

**To plan remaining work, ask a coverage query** ("what do we still need" or "what are our gaps"). Claude is to read sources-checklist.yaml and the `evidentiary_gaps` in log.yaml, then report checklist items still open, logged gaps, and accounts that reference sources not yet gathered.

**To weigh the record, ask a strength query** ("what's the strongest evidence on each issue"). The response goes issue by issue, giving the highest-significance entries, any documentary corroboration, and any unresolved conflicts.

**To confirm interview warnings, ask an Upjohn query** ("have we documented Upjohn warnings"). The skill's HR checklist describes this item as confirming that interviews were preceded by Upjohn warnings and documented. Claude is to check the checklist item and any log entries tagged as Upjohn documentation, and to flag the matter if it is not yet completed.